**Turning off a Claude API key from the shell**

Switching a key off from a terminal needs no JSON payload. An empty POST is enough, with the target key's ID in the URL and three headers: a zero content length, the version `2026-10-21`, and a bearer token for authorization.

```bash
curl https://api.anthropic.com/v1/organizations/api_keys/$API_KEY_ID/disable \
    -X POST \
    -H 'Content-Length: 0' \
    -H 'anthropic-version: 2026-10-21' \
    -H "Authorization: Bearer $ANTHROPIC_API_KEY"
```

This command invokes the Disable API Key endpoint of the Claude API.